The admin panel of a travel-itinerary builder has a single toggle per agency. Switching it off calls the Claude API to clear the agency's eligibility record and does nothing else, because the developer expected the agency's requests to revert to normal retention automatically.

They don't. The record is the zero data retention (ZDR) eligibility mark, stored as `efs_edc_20261119` in the `policy_attestations` of the end customer's user profile. It tells Anthropic that the platform established the customer's eligibility. Removing it doesn't stop that customer's requests from being sent with ZDR.

The toggle needs two steps in a fixed order. First, stop sending the agency's requests with ZDR. Second, update the user profile with the `platform-efs-attestation-2026-11-05` beta and set `efs_edc_20261119` to `null`. Skip the second step if the agency also has Enterprise Frontier Safeguards through the platform.